Kwame, a data engineer at a publishing house, is designing a database table to mirror the permission groups of his company's Claude Enterprise organization and needs to decide on columns.

He can start from the example 200 response of the Claude API's List RBAC Groups endpoint, `GET /v1/organizations/rbac_groups`. The group object in its `data` array has seven fields: `id`, `created_at`, `name`, `role_ids`, `source_type`, `type` and `updated_at`.

```json
{
  "id": "rbac_group_012rppKaSVsmTo6NqRDXQXNF",
  "created_at": "2024-10-30T23:58:27.427722Z",
  "name": "Engineering",
  "role_ids": [
    "rbac_role_016J8xVtKpDq3Wy9ZmN2hR4s"
  ],
  "source_type": "direct",
  "type": "rbac_group",
  "updated_at": "2024-10-30T23:58:27.427722Z"
}
```

Six of the example's values are strings, including the two timestamps, and `role_ids` is an array, so Kwame gives it a separate linking table. He fills both tables from this endpoint, which belongs to the RBAC Groups API and is offered to Claude Enterprise organizations only.